Lin is debugging a remote MCP server she didn't write, from a virtual machine in the cloud. She worries that a hostile server could send markup that runs in her browser, flood her with output, or point a login flow at the cloud provider's internal instance endpoint.

The MCP Inspector (v2) is designed with that threat in mind: it regards any server under test as untrusted input. Content that the server sends is escaped, sandboxed or bounded. OAuth requests that the server is able to steer are kept away from cloud metadata services. These protections cover what a server sends and where it can direct OAuth traffic. They don't change the separate fact that a stdio server the Inspector launches runs as Lin's own user and can usually read what the Inspector can.